Sections are a sidebar feature of the new look in Claude, the beta layout for the web and Claude Desktop that is rolling out gradually on Free, Pro, Max and Ultra plans. A section groups chats, artifacts, projects and apps under a heading of your own. An item can be added in two ways: drag it into the section, or click the item's three-dot menu "···" and select "Move to section."